A team building a deployment agent notices that guidance from the stronger model sometimes ignores a rollout plan the faster model had worked out. Looking closer, they see that the plan appeared only in the faster model's thinking blocks and never in its visible text.

They are using the advisor tool, a beta Claude API feature (header `advisor-tool-2026-03-01`) where an executor model consults a higher-intelligence advisor model. The transcript that the advisor reads includes the developer's system prompt, the tool definitions, earlier turns and tool results, and the text the executor has written so far in the current turn. Thinking blocks are something developers should not count on the advisor seeing, so a plan that exists only there might not reach it.

For the advisor to weigh the rollout plan dependably, that plan needs to appear in one of the included parts, such as the executor's text.